**`flagged_messages:read` works across a whole organization**

`flagged_messages:read` names the scope of the access token that reads a Safety Case's flagged messages on Claude Platform, through the Safety Cases API (beta). A Safety Case is a review request from Anthropic that lists flagged messages for your team to investigate. Obtaining the token requires the admin role in your Claude Console organization. Its coverage isn't tied to a workspace: a token you got for one workspace covers all workspaces in that organization.